**`agent.get_prompts()` on a LlamaIndex ReAct agent**

`get_prompts()` returns the prompts that a LlamaIndex ReAct agent uses to select tools. The Claude Cookbook's ReAct agent tutorial (March 2024, Python) calls it on a Claude-backed `agent` created with `ReActAgent.from_tools`, loops over the returned items and prints each value's `.template`. The system prompt is stored under the key `agent_worker:system_prompt`, and its template includes the placeholders `{tool_desc}` and `{tool_names}`.

```python
prompt_dict = agent.get_prompts()
for k, v in prompt_dict.items():
    print(f"Prompt: {k}\n\nValue: {v.template}")
```